**How do I test both directions of my channel from a terminal?**

*I've got the `webhook.ts` sample channel for Claude Code running on port 8788, but I don't have a chat app hooked up. How can I see what goes out and push something in?*

Use curl against the two HTTP paths. `GET /events` keeps an SSE (server-sent events) stream open, so you can watch replies and permission prompts live:

```bash
curl -N localhost:8788/events
```

`POST` handles inbound messages and is gated on the `X-Sender` header. The sample trusts only the value `dev` and answers other senders with a 403:

```bash
curl -d "list the files in this directory" -H "X-Sender: dev" localhost:8788
```

A real bridge would check the platform's user ID instead. Channels, the MCP servers that push events into a session, are in research preview; Team and Enterprise organizations must enable them explicitly.